To decide between running a tool and treating a reply as complete, an application using Claude on Amazon Bedrock needs to know why generation ended. That information accompanies each response, so no guessing from the text is required. In Python the check looks like this:

```python
if response["stopReason"] == "tool_use":
    ...  # Claude wants to call a tool
```

The value being compared is the stop reason, stored under the key `stopReason`, and it separates a natural finish from a request to use a tool.